**Ten seconds, written three ways**

The same ten-second period is `10 * time.Second` in Go, `10` in Python and `10_000` in TypeScript when configuring memory sync for self-hosted Claude Managed Agents (beta). The snippets below pair that period with a mode that merely logs the files it would delete from the memory store. Both settings are options of `EnvironmentWorker`.

```go
environments.EnvironmentWorkerOptions{
    // other options omitted
    MemorySyncInterval:  10 * time.Second,
    MemorySyncDeletions: environments.MemorySyncDeletionsLogOnly,
}
```

```python
EnvironmentWorker(
    client,
    environment_id=environment_id,
    environment_key=environment_key,
    workdir="/workspace",
    memory_sync_interval=10,
    memory_sync_deletions="log_only",
)
```

```typescript
new EnvironmentWorker({
  client, environmentId, environmentKey,
  workdir: "/workspace",
  memorySyncIntervalMs: 10_000,
  memorySyncDeletions: "log_only",
})
```